**Support thread: "I'm an Admin and can't set up Inference hooks"**

*Question.* I hold the Admin role in our Claude Enterprise organization. A colleague asked me to connect our AI security server to Claude, but the claude.ai settings nav has no Inference hooks entry. What am I missing?

*Reply.* Two things are in your way. The first is your role. Configuring Inference hooks takes the `organization:manage` permission, and only an **Owner** or **Primary owner** has it; **Admin** does not. Your plan is fine, since the feature is offered to Claude Enterprise organizations and no others.

The second is location. Nobody sees a nav entry for it, whatever their role. An owner opens **Organization settings**, goes to **Data and privacy**, finds the **Inference hooks** section and turns on **Allow for your organization**. That switch unlocks the settings page, which opens from the same section and carries the breadcrumb **Data and privacy / Inference hooks**.

*Follow-up.* If our owner flips that switch today, will people's prompts start waiting on a server we haven't finished?

*Reply.* No. Once inspection is running, Inference hooks send each checked item to your server and hold it for an allow or deny verdict before Claude processes it. Prompts and tool calls are covered by default, and checks on uploaded files and their Microsoft Purview sensitivity labels (MIP labels) are in beta. None of that begins when the feature is allowed, because **Allow for your organization** sets **Enforce verdicts** to off every time, including for a configuration that was enforcing earlier. Until an endpoint has been saved, **Enforce verdicts** stays off and shows a **Requires endpoint** badge.